**I'm new to this and just found the Lovable connector for Claude. If I want to send messages and then look over the files and changes in an app, which tools should I know about?**

Six tools in the Lovable MCP Server, the Lovable connector in the Claude marketplace, cover that ground. For messaging there are two: `send_message` and `get_message`. For inspection there are four: `get_diff`, `list_files`, `read_file` and `list_edits`. Files are covered by `list_files` and `read_file`, while diffs and edits are covered by `get_diff` and `list_edits`. Inspecting is one of the four activities the server supports for Lovable projects, together with creating, iterating on and deploying them.